**Stopping advisor consults after a set number**

Suppose an application allows five consults of the advisor model across a conversation. It keeps its own tally, and after the fifth it sends later Messages API requests whose `tools` list omits the `advisor_20260301` entry. Past `advisor_tool_result` blocks can stay in the history untouched. Applications that resend thinking blocks should set `prefix_mismatch_behavior` to `"drop_block"` to avoid a possible 400 error. This client-side counting is how to budget Claude Platform's beta advisor tool per conversation.